**Q: I figured anything about InvokeModel or Converse would be AWS's business and Anthropic wouldn't document it. Is there really nothing on the Claude side?**

There is. The Claude Platform documentation has a page devoted to calling Claude through Amazon Bedrock's `bedrock-runtime` endpoint, the endpoint behind both InvokeModel and Converse:

https://platform.claude.com/docs/en/build-with-claude/claude-on-amazon-bedrock-legacy

Claude Haiku 4.5 is one of the models available that way. On `bedrock-runtime` it takes a Bedrock-style model ID, `global.anthropic.claude-haiku-4-5-20251001-v1:0`, rather than the `claude-haiku-4-5-20251001` ID used on the Claude API or the `anthropic.claude-haiku-4-5` ID listed for Amazon Bedrock outside that endpoint. If your integration uses InvokeModel or Converse, that page is the Anthropic guide that matches it.